An operations coordinator at a small wholesaler spends each Monday typing the same order details into a supplier's portal. The portal has no API, so the developer on her team can't script against it in the usual way, and it sits behind a login. The Claude Code Chrome integration suits this job. It controls the browser using logged-in sessions, so Claude Code can automate tasks on sites where the user is already signed in. Its intended uses are filling forms, automating sites without an API, and testing web apps, which also makes it useful to the developer when he checks the company's own ordering site. Working in Claude Code with the Chrome integration connected and the portal signed in, he can have Claude fill in the weekly forms through the browser.